A trial partner worries that an automated review might quietly drop protection from a document that then gets handed to the other side. The privilege-log-review skill, in the litigation-legal plugin of Anthropic's claude-for-legal repository, addresses this directly. Its ❌ mark, meaning confidently not privileged, is only a recommendation. The output records the rationale for each ❌ so that the attorney can spot-check it.

The instruction to Claude reads: "Never produce an entry that silently strips a privilege designation based on the skill's own subjective call." The designation stays on the privilege log until the attorney removes it. In the review output, these entries appear in a table headed "Recommend remove designation (attorney confirms before stripping)", with the note "Recorded, not executed." The partner reads each reason and makes the removal herself if she agrees.